Priya runs the platform team at a logistics firm that sends Claude Desktop on 3P traffic through an in-house LLM gateway, the server that sits between the app and the model provider. A colleague proposes that the gateway tidy up older messages before passing requests along. She wants to know whether editing history in transit is safe.

On models with preserved thinking, it isn't. Preserved thinking means that the provider ties each thinking block Claude produces to the `system`, `tools`, and `messages` content that came before that block. A Claude Desktop session sends the thinking blocks from earlier turns back in its later requests. If the content those blocks were tied to has changed, the provider can reject the request.

Priya turns the proposal down for those models and keeps the gateway forwarding `system`, `tools`, and `messages` exactly as the session sent them.